A developer whose prototype keeps calling the wrong function and producing text that needs rewriting asks whether another team hit the same wall with several models. Presien did, by its CEO's account. Mark Richards, whose company builds safety intelligence for construction and mining sites, said in Anthropic's case study: "Other models struggled orchestrating complicated tool calls, or produced output that required significant human rework." Of Presien's testing with Claude he said, "the adherence to instruction was precise, the generated content was genuinely usable, and it did all of this through our MCP server architecture, knowing which of Presien's tools to call, without explicit instruction." The MCP server is how Claude reaches Presien's tools and data. These are Richards's observations from Presien's own evaluation.